**Briefing for engineering leaders: the adoption gap in Anthropic's 2026 Agentic Coding Trends Report**

**What the document is.** The report identifies eight trends that Anthropic predicted would define agentic coding in 2026. Agentic coding here means software development in which AI agents carry out implementation work. Anthropic says the report was inspired by its own experiences working with customers.

**The central competitive claim.** According to the report, the trends illustrate a widening gap between early adopters and late movers. The foreword names three groups that it sees as placed to benefit, and attaches a different claim to each.

1. Organizations that figure out how to scale human oversight without creating bottlenecks are, the report says, better positioned to maintain quality while moving faster.
2. Teams that master agent coordination across the software development lifecycle can ship features in hours instead of days, Anthropic claims.
3. Companies that extend agentic coding beyond engineering teams to less technical roles stand to unlock productivity gains across their entire organization.

Every one of these claims carries a condition. Keeping quality at higher speed is tied to oversight that scales without bottlenecks, the faster shipping to mastering coordination, and the organization-wide gains to spreading the practice past engineering.

**How much weight the predictions carry.** Anthropic states that its predictions reflect what it was seeing with customers at the time, "not certainties about tomorrow." The company offers them as a framework for thinking about the year ahead and adds that it knows "the future will surprise us."